**Update Bundle Repositories when another repository takes the name**

Update Bundle Repositories, in the beta Claude Tag API for Claude Enterprise organizations, gives three different results in this case: a Bundle holds `acme/api`, that repository is renamed `acme/api-v1`, and another repository takes `acme/api`.

| Write access list sent | Result |
| --- | --- |
| `["acme/api"]` | `repository_renamed`, mapping `acme/api` to `acme/api-v1` |
| `["acme/api-v1"]` | Nothing changes |
| `["acme/api", "acme/api-v1"]` | Both repositories are granted |

Granting only the repository that took the name requires two requests: both entries first, then `["acme/api"]`.